**Installing freshly published Claude Code plugins and hosting marketplaces on GitLab**

A plugin that has just been published to a marketplace no longer needs a manual marketplace update before it can be installed in Claude Code, because the install command refreshes the marketplace first. Teams that keep their marketplace on GitLab can point to a bare `gitlab.com` repo URL, nested subgroups included, and it clones like one on `github.com`. Both behaviors arrived in Claude Code 2.1.232, and the command in question is:

```
/plugin install plugin@marketplace
```